**User clicks Stop, I send `user.interrupt`, and the workflow run is over. Correct?**

Not correct. `user.interrupt` stops the agent's turn and ends no run. In Claude Managed Agents (beta), no event you send ends a workflow run, which is the background execution of a multi-agent program that the agent wrote. You can send a `user.message` asking the agent to stop its runs, and then the agent does the stopping.

Archiving the session can also end a run. An archive that succeeds ends each open run with this result:

```json
{"type": "stopped"}
```

The archive request might instead return 400 while a run is open, and its `error.details.error_code` can be `"workflow_run_open"`. Handle both outcomes.